**Growing an application and running only what is needed**

A team whose Claude-based video script tool already covers Educational and Entertainment scripts may later want to support Reviews. Ideally the new genre can be added without disturbing the ones that work. The team also wants to avoid paying for processing that a given request does not require. A design that classifies each request and sends it to a single specialized pipeline offers both properties, scalability and cost efficiency, and that design is the routing workflow.